A user who receives an on-brand draft through Tribe AI's Brand Voice plugin for Claude Cowork is meant to get an account of it as well. That account briefly points out the guidelines that were applied, gives the reasoning for the main voice and tone decisions, and flags places where guidelines were adapted to fit the context. An offer to refine the draft from feedback comes with it. These post-generation duties are assigned to Claude by the plugin's brand-voice-enforcement skill.